Okta can act as a workload identity provider for Workload Identity Federation (WIF) with the Claude API. In this role, Okta issues OIDC access tokens to an Okta service application through the OAuth 2.0 `client_credentials` grant. The flow has three steps: the workload authenticates to Okta, it receives a signed JSON Web Token (JWT), and it exchanges that JWT with Anthropic for a short-lived access token.